# Four mistaken beliefs about a fully typed Claude client

Every request and response in the Anthropic Rust SDK (in beta) has a type, which leads some developers to wrong conclusions about what the library can reach. In the examples, `new_parameter`, `new_field` and `/v1/widgets` are placeholders.

**Belief: a parameter without a builder method cannot be sent.**
The built params accept untyped additions through `extra_field()`, which takes a name and a value:

```rust
let params = params.extra_field("new_parameter", true);
let message = client.messages().create(params).await?;
```

**Belief: a response field without a type cannot be read.**
Converting the response to JSON makes it readable. Add the crate with `cargo add serde_json`, then index by name. When the response has no such field, the lookup gives null.

```rust
let fields = serde_json::to_value(&message)?;
println!("{}", fields["new_field"]);
```

**Belief: an endpoint without an SDK method needs a second HTTP library.**
The same client offers `get()`, `post()` and the other HTTP methods:

```rust
let body = json!({ "name": "my-widget" });
let widget: Value = client.post("/v1/widgets").json_body(&body).await?;
```

**Belief: beta API features must be assembled by hand.**
They have a typed route. Take the types from `anthropic::types::beta`, name the beta on the params builder with `add_beta()`, and send the call through `client.beta()`:

```rust
let params = MessageCreateParams::builder()
    .model(Model::ClaudeOpus5_6)
    .max_tokens(1024)
    .messages([BetaMessageParam::user("Hello, Claude")])
    .add_beta(AnthropicBeta::ContextManagement2025_06_27)
    .build();
let message = client.beta().messages().create(params).await?;
```

The message here is a `BetaMessageParam`, and the call goes to `client.beta().messages()`.